A team behind a mobile puzzle game wants Claude to inspect their analytics tables and then log any data problems for the engineers. Two separate MCP (Model Context Protocol) servers supply the tools, one for the warehouse and one for the code host. The developer writing the Agent Skill, the packaged instructions Claude loads from `SKILL.md`, is unsure how to point at each tool.

Each reference pairs a server with a tool:

```markdown
Use the BigQuery:bigquery_schema tool to retrieve table schemas.
Use the GitHub:create_issue tool to create issues.
```

Left of each colon sits an MCP server name, here `BigQuery` and `GitHub`. The part on the right, `bigquery_schema` or `create_issue`, is the name of a tool within that server. Writing both halves is what makes the name fully qualified, which avoids "tool not found" errors.